**`/status` says `unavailable` next to Peer address**

*My Claude Code session on Linux isn't getting messages, and the `Peer address` row in `/status` reads `unavailable`. What does that mean?*

The session is running without an inbox socket, the endpoint where your other sessions on the machine deliver cross-session messages. On macOS and Linux, Claude Code won't create that socket in a directory it can't accept, for example one owned by another user. In that situation it switches to a private per-user directory, `/tmp/cc-socks-<uid>`.

If no directory is acceptable at all, the session goes on with no inbox. Claude Code shows a notice, and the `Peer address` row displays `unavailable` along with the reason. For the full refusal, look in the `--debug` log.